**Filename recognition in `ant apply`**

When `ant apply` (the Anthropic CLI's sync command for Managed Agents resource files) walks a directory, it can identify a resource by filename, provided the resource kind leads the name. `agent.md` and `environment_staging.yaml` are recognized this way; `staging-environment.yaml` is not, because the kind comes last. Vaults are the exception to filename matching: no name makes a file a vault. A vault file located outside the `vaults/` directory has to declare `type: vault`.